Nkechi is early in her security career and has noticed what might be a flaw in an Anthropic system. She isn't certain that it is real, and she has sat on it for days, worried that an outsider's report would be unwelcome.

Anthropic's stated position addresses that worry. The company says that the security of its systems and user data is its top priority, and that it appreciates the work of security researchers who act in good faith in identifying and reporting potential vulnerabilities. The word "potential" fits her case, since what she has is a suspected problem. The way forward for Nkechi is to review Anthropic's Responsible Disclosure Policy, which contains a section called "How to Submit a Report," and to send her finding in the way that section describes.